**Who secures session data on a developer's computer**

Securing and deleting session data that sits on developers' computers falls to the organization. That data comes from local sessions, known as Claude Code (local mode), which runs in the terminal or Claude Desktop's Code tab, and Cowork (local mode), which runs in Claude Desktop. Data held on Anthropic's servers comes from Claude Code cloud sessions. A transcript that exists both locally and on Anthropic's servers is a Remote Control transcript.